**A two-request Resumable Messages turn**

Resumable Messages (beta, Claude API) can assemble one assistant turn from two responses. In an example with `claude-opus-5-6`, response 1 finishes a `thinking` block and then stops at `max_tokens` while inside a `text` block. After the client resumes with the token, response 2 delivers that text block whole: the output written before the pause plus the new output. The finished turn consists of the thinking block from response 1 and the text block from response 2.